Six tables make up the layout into which the anthropics/healthcare fraud-detection skill maps a payer's claims: `claims`, `claim_lines`, `claim_dx`, `members`, `enrollment` and `inpatient_stays`. Because this layout is the contract for the mapping, the LOAD-CLAIMS onboarding guide has Claude read its definition before doing anything else. That definition is the file `${CLAUDE_PLUGIN_ROOT}/skills/fraud-detection/claims-schema.sql`.